Bytecode precompilation of unusual syntax and constant resolution during `require` are load-time edge cases that have broken Anthropic's Ruby SDK in the past on two runtimes, JRuby and Ruby 4 (Prism). People run the gem on both, yet CI covers neither, and the stated support is Ruby 3.2+. That history is the reason the contributor guide CLAUDE.md in anthropic-sdk-ruby wants load-time code kept boring and reports from JRuby and Ruby 4 users taken seriously.